Translators at a localization agency download job files by hand from a dozen client websites each morning. The agency's developer wants Claude to do the clicking and asks whether the company's current cloud account will do.

The fitting feature is the browser toolset, one of the browser and computer use SDK toolsets in the Python and TypeScript SDKs. The toolsets are in beta and limited to select Claude models. They are offered on the Claude API, Amazon Bedrock, Claude Platform on AWS, Claude Models on Google Cloud (Anthropic managed and Google managed), and Microsoft Foundry (hosted on Anthropic or hosted on Azure).

Finding the agency's platform in that list settles only half of the question, because the supported models differ by platform. The developer checks platform and model as a pair: Claude Sonnet 5.6, for instance, is listed on the Claude API but not on Amazon Bedrock.